# Code review: a "mouse-only" desktop agent

The change below uses the Anthropic Python SDK's beta computer toolset (`computer_toolset_20260801`). `MyDesktop` subclasses `BetaAbstractComputerToolset20260801`, the desktop has a mail client installed, and `backend`, `window_title` and `post_to_team_chat` belong to the author.

```py
desktop = MyDesktop(backend, configs={
    "type": {"enabled": False},
    "key": {"enabled": False},
    "hold_key": {"enabled": False},
})
...
post_to_team_chat(backend.window_title())
```

**1. No approval step exists.** The constructor insists on a `confirm` callback (the function asked before each call runs) only while `type`, `key` or `hold_key` is enabled, so this code constructs. With no callback, though, nothing is ever asked, and that covers clicks.

**2. The keyboard is still reachable.** Disabling those three tools leaves key presses possible. A click, scroll or drag carries a `text` value to the driver, and it can press any key. Please add `confirm` and have it ask about calls that carry `text`.

**3. Clicks need a person on this desktop.** `confirm` receives the tool and its input; it cannot see what a click does on the screen. Where applications can send, pay or delete, as a mail client can, a person should approve clicks too.

**4. Escape the prompt.** When you add the callback, show the tool name with `json.dumps(context.input.to_dict(), indent=2)`. It escapes every non-ASCII and control character, so invisible characters relayed from the screen appear to the approver, who must read what will really run.

**5. The window title is forwarded unchecked.** Screen contents, window titles and clipboard text are untrusted. None of them should be executed, stored as trusted or forwarded without a check.